**Q: Give me the URL paths. Where do the ZDR and HIPAA statuses for dynamic workflows apply?**

Three endpoints are listed as applicable:

- `/v1/agents`
- `/v1/sessions`
- `/v1/environments`

Dynamic workflows are the Claude Managed Agents beta feature that lets an agent write a program to run many agents and combine their results. For all three endpoints, the HIPAA status is "Not eligible", which applies to all Managed Agents sub-features. The zero data retention (ZDR) status is "Not eligible" too, except for self-hosted Managed Agents under Legacy ZDR. Sessions are stateful resources, so transcripts persist until you delete them.